**Thinking blocks that land in the wrong session**

When a store multiplexes several conversations and its session keys are wrong, thinking from one conversation can be sent as part of another. The Claude API's preserved thinking check rejects the match, and repairing how sessions are keyed resolves it. The label depends on length, which can mislead: a short conversation is reported as kind `multiple` with pattern `system_and_tools_changed`, as though the prompt and tools had been re-rendered. On a long conversation the diagnosis is kind `unrelated` with pattern `foreign_prefix`.